During rehearsal week, a theater's lighting assistant rejects every command with status 400 and this message:

```
Schema is too complex for compilation.
```

The technician validates each of the 30 tool schemas separately and finds nothing wrong with any of them.

The message concerns all of them together. For structured outputs, which cover strict tool use (`strict: true` on tools), the Claude API compiles a request's JSON schemas and applies internal limits to the size of the compiled result. This error says the combined complexity of the schemas is beyond what can be compiled efficiently. Thirty tools sit far below the explicit limit of 256 strict tools per request, but meeting that limit doesn't rule the error out. The technician needs to reduce schema complexity across the request. Some rules and limits differ on Claude 5.5 and earlier models.